**Q: If the first run falls short, I believe launch-your-agent can adjust the rubric without creating a new agent version. Is that so?**

Yes. In the grade-and-iterate step of Anthropic's launch-your-agent skill for Claude Code, a rubric edit is free, while a change to the system prompt or tools creates a new agent version (v2). Before changing anything, Claude reads the grader's verdict and the outputs against both the rubric, which defines "done" for the Claude Managed Agents outcome, and the known-good answer for eval case 1, laid out in a grading table. The next move is picked via AskUserQuestion. Claude then changes only one thing and kicks off the run again.